GovTribe's listing in the Claude marketplace shows 24 tools. One is called Documentation; the other 23 are search tools whose names all begin with Search_. Together the search tools cover federal contracts, federal grants, state and local contracts, major defense programs, vendors, contacts, government files, government-related news and category codes. Examples include Search_Federal_Contract_Opportunities, Search_Federal_Grant_Programs, Search_State_And_Local_Contract_Awards and Search_Psc_Categories.